**The `multiagent` type `multiagent_20261001` and self-started runs**

An agent's `multiagent` type determines whether it can begin a dynamic workflow run on its own initiative in self-hosted Claude Managed Agents 0.20.0. With the type `multiagent_20261001`, the agent can start a run even though nobody asked for one, and a single run can start up to 1,000 agents. Dynamic workflows are on by default in this release. Operators who leave them on should limit what a run spends.